**What happens when context fills up in Claude Desktop**

A long Claude Code session in the Code tab of the Claude Desktop app doesn't halt once its context is full. Claude automatically condenses the conversation into a summary and carries on with the task. If you would like context space back sooner than that, you can start the summarization yourself with this command:

```
/compact
```